**Runbook: Taking a Tool-Heavy Claude Agent to a Second Cloud with Context Editing**

An agent that calls many tools fills its context with old results. Context editing clears selected content from the conversation history on the server before the prompt reaches Claude. Its two strategies are tool result clearing (`clear_tool_uses_20250919`) and thinking block clearing (`clear_thinking_20251015`). Run these checks before you deploy such an agent on another platform.

**Step 1: Confirm the API.** Context editing is delivered through the Messages API. On every supported platform its status is beta and its model coverage is all models.

**Step 2: Find the target platform.**

| Provider | Platform | Messages API status |
| --- | --- | --- |
| Anthropic | Claude API | Beta |
| Amazon | Amazon Bedrock | Beta |
| Amazon | Amazon Bedrock (bedrock-runtime) | Beta |
| Amazon | Claude Platform on AWS | Beta |
| Google | Claude Models on Google Cloud (Anthropic managed) | Beta |
| Google | Claude Models on Google Cloud (Google managed) | Beta |
| Microsoft | Microsoft Foundry | Beta |

Amazon has three entries and Google Cloud has two, so record the exact platform name in the deployment notes.

**Step 3: Carry the beta header over.** Each request that uses context editing needs `context-management-2025-06-27`. Switching models does not remove this requirement, because the feature is in beta on every model, from `claude-opus-4-5-20251101` to `claude-opus-5-6`.

**Step 4: Label the dependency.** A beta header opens experimental features and new model capabilities before they join the standard API. Mark context editing as a beta dependency in the agent's configuration so that later maintainers know why the header is there.